**The `header` field of a question (Claude Agent SDK)**

`header` appears on each question in the input of `AskUserQuestion`, the Claude Agent SDK tool for Claude's clarifying questions. It is a short label for the question, with a maximum of 12 characters. The full text to display lives in the separate `question` field. For the question "How should I format the output?", the label can be "Format":

```json
{ "question": "How should I format the output?", "header": "Format" }
```

The snippet leaves out the question's other two fields, `options` and `multiSelect`.